Looping over each item of a YAML list in a Claude Code plugin's settings file calls for real parsing: `yq -o json '.list'` turns the list into JSON, and `jq -r '.[]' | while read -r item` walks through it. This route depends on yq, installable with `brew install yq`. A lighter substring test is meant only for simple checks:

```bash
# YAML: list: ["item1", "item2", "item3"]
LIST=$(echo "$FRONTMATTER" | grep '^list:' | sed 's/list: *//')

if [[ "$LIST" == *"item1"* ]]; then
  # List contains item1
fi
```

Both approaches, applied to the extracted YAML in `FRONTMATTER`, appear in the parsing reference of plugin-dev's plugin-settings skill.